At a property-management software company, the Claude-based ticket router does well on password resets and invoice questions. Then a landlord writes three rambling paragraphs that mix a payment dispute, a broken export button and a threat to cancel. The developer's test tickets contain nothing like it.

Edge case handling is the success criterion for this gap. It evaluates how Claude performs on unusual or complex tickets.

The method is to create a test set made up of edge cases, such as that landlord's message, and measure routing accuracy on it: the percentage assigned to the correct team on the first try. The goal is at least 80 percent accuracy on these challenging inputs. That bar sits below the 90–95 percent that industry benchmarks often set for routing accuracy across all tickets, so the two figures are best reported side by side.